**FSIG solution exploration**

The Financial Services Interest Group (FSIG) of the Model Context Protocol (MCP) community may discuss potential solutions and recommend them. It may also collaborate with relevant Working Groups to prototype approaches, including exploratory extensions specific to finance. The purpose of such prototyping is to test whether an approach is feasible and to clarify requirements. FSIG is not the default owner of standards-track deliverables.